Marking a task as completed is reserved for the user; the assistant can say that something looks finished, but it can't close the item itself. To see work in progress and spot items waiting on your input, you open the **Tasks** tab. The main conversation thread gets a post when work wraps up or a decision is required. That is how task tracking operates in Claude Duet, Anthropic's research preview of Claude for invited Pro, Max, and Ultra users in the US, India, Indonesia, Brazil, and Japan.